**Q: What's the policy on mutable state in anthropic-sdk-ruby?**

The repository's CLAUDE.md contributor guide says that immutable things should actually be immutable, and it spells that out in four practices. Constants and lookup tables are frozen. Anything handed to user code is deep-frozen with `Util.deep_frozen_copy`, which is what the middleware path does for the `APIRequest` object it passes along. Arrays and hashes supplied by a caller are copied with `dup` before the SDK stores them. Finally, the code doesn't hand out references that would let callers mutate state the SDK presents as fixed.